**Is concatenating the initial running text with the final output valid? I'd rather not lose any history.**

*This is for async tools on the Claude Messages API, after I left an empty response out of `messages`.*

It's valid, but risky. When your last `user` message holds a call's first `status: "running"` result and the call finishes, the API accepts one block with the text of both. The problem is how that block can read to Claude. Text that says the work is still running can lead Claude to call `wait`, the tool that it uses when it has nothing to do until a result arrives, and not report the outcome. Replace the block with the final result alone instead, and keep only the identifying detail, such as the job ID.